**How the hookify plugin's `/hookify:list` command works**

Hookify is a plugin in Anthropic's claude-plugins-official repository on GitHub. It lets people create hooks, which watch for unwanted behavior, by writing small markdown rule files in place of editing `hooks.json`. One of its helper commands, `/hookify:list`, shows every hookify rule configured in the current project. The command is defined in `plugins/hookify/commands/list.md`, a markdown file of instructions addressed to Claude.

That file opens with a short block of frontmatter, the YAML settings at the top of a markdown file:

```
---
description: List all configured hookify rules
allowed-tools: ["Glob", "Read", "Skill"]
---
```

The three allowed tools line up with the work the command describes. Before anything else, Claude is told to load the `hookify:writing-rules` skill so that it understands the format rules are written in. Next comes discovery. Rule files sit in the project's `.claude` directory and share a naming convention, so a single Glob search finds them:

```
pattern: ".claude/hookify.*.local.md"
```

The third stage is reading. Claude opens each matching file with the Read tool and pulls four fields out of its frontmatter: `name`, `enabled`, `event` and `pattern`. It also takes a preview of the rule's message, limited to the first 100 characters. Those extracted values are the raw material for the report that the command then presents to the user.